Before moving a Zero Data Retention (ZDR) workload to a different model on Claude Platform on AWS, an organization should check whether that model demands 30 days of retention. Some do, unless the organization qualifies to run them under ZDR, and the Anthropic account representative can say whether it qualifies. Without qualification, the workload belongs on a model free of that requirement, or the organization can consider the other ways of using such a model. Models with this rule are called Covered Models, and Claude Opus 5.6 is among them.